A preview on the beta Stream Events endpoint for Claude Managed Agents on Amazon Bedrock can end in two ways. Normally the final event arrives with the full content, which is the version to rely on, since the deltas requested through `event_deltas[]` are delivered on a best-effort basis. An error or interrupt that cuts the model request short leaves no final event at all. In that case the signal that the preview is over is `span.model_request_end`.